SCIM-synced groups in Claude Enterprise are groups brought in from the organization's identity provider (IdP), such as Okta or Entra ID, through SCIM directory sync. During setup of role-based access control (RBAC), an organization that uses SCIM directory sync can rely on these groups instead of building them by hand in Organization settings > Groups. There is one limit tied to provisioning mode: if the organization uses Invite only or JIT provisioning, SCIM-synced groups aren't supported, and only manually created groups work for RBAC.